An observation planner for amateur astronomers marks every new message for caching. A few turns in, the Claude Messages API rejects the call with a 400 and `error_code` `thread_unsupported_request`.

The planner uses message threads (beta, header `message-threads-2026-08-12` on every request), enabled by the `thread` field, which keep the conversation on the server. A request with `thread` can carry at most 4 `cache_control` breakpoints, and a fifth returns this error.

The same code can come from other features, so the handler should read `error.details.unsupported`. When present, that field names the offending feature. The planner then either removes the feature or sends the full conversation without `thread`. The field is not always present, and it can hold a value the handler has never seen. Treat an unrecognized value as an instruction to send without `thread`.